**Where are the docs for the Anthropic Java SDK, and how do I get a mistake in them fixed?**

The documentation for the Anthropic SDK for Java, the library developed in the GitHub repository anthropics/anthropic-sdk-java, lives at platform.claude.com/docs/en/api/sdks/java. If you spot an error there or want something explained differently, the route given in the repository's CONTRIBUTING.md is to open an issue describing the change you suggest. Its wording is short: "To suggest changes, open an issue." So the place to read is the platform.claude.com page, and the way to propose an improvement to that page is an issue.